A link to a Claude artifact that outsiders could open earlier may stop working on a Team or Enterprise plan because of an organization setting. Links created with the "Anyone with the link" option normally open for every holder of the link, inside or outside the organization. An owner can disable them until the setting is switched on again, with an exception for any artifact that an owner has individually allowed. The setting responsible is External sharing.